**The `platform` value in `cma-values.yaml`**

`platform` identifies the kind of Kubernetes cluster that self-hosted Claude Managed Agents runs on when it isn't Google Kubernetes Engine. Use `eks` for Amazon EKS, `aks` for Azure Kubernetes Service, or `generic` for any other cluster:

```yaml
platform: eks
```

Each of the three requires the upstream Agent Sandbox controller with its extensions, along with a network plugin that enforces NetworkPolicy. Complete values files for every kind of cluster are in the release archive under `kubernetes/chart/examples/`. The Amazon EKS example deletes a session's files after 7 idle days.